**"Enable group mappings" in a Claude child organization**

**Enable group mappings**, under **User provisioning** in a Claude child organization's admin settings, is turned on to map an identity provider's groups to roles. In each child organization, the admin chooses SCIM directory sync or just-in-time (JIT) provisioning, turns on **Enable group mappings**, selects + on a role, assigns a group and chooses that group's identity provider. Seat-tier mappings work the same way but are available for Claude Enterprise organizations only. These steps belong to multiple identity providers, in beta for parent organizations enrolled in centralized management on Enterprise plans and Claude Platform.